**How to start using the ZoomInfo plugin with Claude**

The ZoomInfo plugin in the Claude plugin marketplace on claude.com gives Claude company and contact search, lead enrichment, lookalike finding and AI-ranked contact recommendations. It also includes pre-built skills, each of which links multiple ZoomInfo tools into a full business-to-business (B2B) sales workflow.

**Step 1: Check the requirements.** You need a ZoomInfo account. The plugin works in Claude Code and in Claude Cowork.

**Step 2: Connect and sign in.** Connect to the hosted ZoomInfo MCP (Model Context Protocol) server, then sign in through your browser. No developer app has to be set up.

**Step 3: Decide which outcome you want.** The pre-built skills produce finished go-to-market (GTM) jobs. The ones named in the listing are researching an account, mapping the buying committee, sizing your TAM (total addressable market), scoring accounts and leads, preparing for a meeting, and analyzing a competitor or tech stack. The listing adds that there are many more.

**Step 4: Describe that outcome in a prompt.** According to the listing, Claude selects the right skill and tools from your description. These are three of the prompts it suggests trying:

- "Build a list of VPs of Engineering at Series B startups in NYC with 50-200 employees."
- "Find companies like Snowflake and rank the best-fit accounts."
- "Size the TAM for mid-market fintech in North America."